A cooking-class assistant begins each session in "beginner mode." When a student passes a knife-skills quiz, the backend swaps in a new system prompt with advanced instructions and resends the conversation. On a Claude model with preserved thinking, requests after the swap sometimes fail with a 400 error.

The swap is the likely cause. On models with preserved thinking, rebuilding the system prompt partway through a conversation invalidates every later thinking block, meaning the blocks of Claude's reasoning returned in its assistant turns. The Claude API request can then get a 400 error.

A mid-conversation system message fits this need. The developer leaves the original system prompt exactly as it was and adds the advanced instructions as a system message at the point in the conversation where the student levels up. The history stays append-only, with thinking blocks passed back unchanged.